Minutes after a food-truck owner finishes connecting a social-media caption app, every caption request fails with `user_profile_not_billable`. The approval itself had gone through, which confuses the app's lone developer.

The app uses Linked billing, a beta feature on the Claude API that charges an app's usage to the customer's Claude organization. This owner's account belonged to no Claude Platform organization, so the approval page offered **Set up Claude Platform**. That option opens the Claude Console to create an organization and then returns to the approval. Creating the organization isn't the whole job: until it has billing set up, requests billed to it get `user_profile_not_billable`. The developer can catch that error and ask the owner to set up billing for the new organization.